**Turning corrections into a better skill**

**Q:** So I've been using my Agent Skill for a while, and every so often the agent slips up and I have to set it straight in the chat. It feels like those fixes should go somewhere permanent. What do people do with them?

**A:** Write them into the skill's gotchas section. That is the list in `SKILL.md` of environment-specific facts that defy reasonable assumptions. When the agent makes a mistake you have to correct, add the correction there as a concrete statement, such as "The `users` table uses soft deletes. Queries must include `WHERE deleted_at IS NULL`." Doing this is one of the most direct ways to improve an Agent Skill iteratively.